An IT administrator at a design agency keeps a wiki note asking staff to use only certain models in Claude Code and to leave the longer reasoning mode switched off. People forget the note within a week.

Two Claude Code settings can replace it. `availableModels` restricts which models users can pick. `alwaysThinkingEnabled` can turn extended thinking off for every session.

Both keys have the scope `Any file`. They can go in the user file `~/.claude/settings.json`, the project file `.claude/settings.json`, the local file `.claude/settings.local.json`, or managed settings, which are the settings an organization deploys. The administrator can place both keys in the agency's managed settings, while an individual developer with the same goals could use a personal or project file.